At a law firm, the IT administrator is asked whether the firm can fetch its full AI spending programmatically. The firm has Claude Enterprise on a seat-based plan, and he wants to know whether the figures would show everything the firm pays.

They would not. The usage and cost endpoints of the Claude Enterprise Analytics API, announced on May 7, 2026, are in beta for Claude Enterprise organizations on consumption plans. For seat-based plans, the cost data only covers extra usage.

The plan type therefore decides how to read the numbers from `user_cost_report` and `cost_report`. On the firm's seat-based plan, the administrator should label any cost figure from these endpoints as extra usage and should not present it to the partners as the firm's total spend on Claude.